An admin may notice a workspace in the Claude Platform organization that no one on the team created, appearing right after a developer became the first member to sign in to Claude Code with a Claude Console account. Anthropic added it automatically at that sign-in. It is the Claude Code workspace, and its job is to hold Claude Code's keys, usage and rate limits apart from everything else that the organization runs.